**We're about to enable the merged chat and Cowork experience in Claude, but a handful of people shouldn't see it yet. How do I hold them back?**

On an Enterprise plan, do it in this order. First, move those people to a custom role with Chat and Cowork unified turned off. Check the role carefully, because new roles start with All capabilities, which includes it. Then turn on the organization setting and clear that role in the list that opens, since every eligible role (one with both Chat and code execution) starts out selected. One catch: if your organization is still on by default because no admin has set it, the experience turns on for eligible roles on December 8, 2026, even ones where you turned it off.